# Field guide: telling the two Amazon Bedrock offerings apart in an inherited codebase

An unfamiliar repository that calls Claude "on Bedrock" can be using either of two offerings. The hostname, client name, and beta mechanism reveal which.

**Signs of `bedrock-mantle`**

```text
host:    bedrock-mantle.{region}.api.aws
path:    /anthropic/v1/messages
client:  AnthropicBedrockMantle
betas:   anthropic-beta header
```

This offering exposes the Messages API.

**Signs of `bedrock-runtime`**

```text
host:    bedrock-runtime.{region}.amazonaws.com
API:     Bedrock Converse / InvokeModel
client:  AnthropicBedrock or the Bedrock SDK
betas:   anthropic_beta field of the InvokeModel request body
```

**Clues that do not separate them.** Both offerings authenticate with AWS IAM (SigV4) or an Amazon Bedrock API key. Both are limited to the beta features that Amazon Bedrock supports. Both use the Bedrock Console, and AWS manages rate limits and quotas for both.

**When the code matches neither.** The service may be using Claude Platform on AWS, a separate product that Anthropic operates. The hostname suffix is a weak clue here, because that product's base URL ends in `.api.aws` just as the `bedrock-mantle` one does. The difference changes where an operator works. The console for Claude Platform on AWS is the Claude Console at `platform.claude.com`, accessed through the AWS Console, and Anthropic manages its rate limits and quotas.

**When the code matches more than one.** This can be deliberate. Claude Platform on AWS has a capacity pool that is separate from Amazon Bedrock and from the first-party Claude API, and workloads can run on more than one platform and fail over between them.